Before retiring an add-on in her nonprofit's Claude organization, Esperanza wants to check whether it has been passed on to anyone. She has been asking around in chat, and she hopes a script could both report on that and undo it.

The reporting half is available in the Anthropic Python SDK as plugin shares. The beta method `client.beta.organization.plugins.shares.list(plugin_id, **params)` calls GET /v1/organizations/plugins/{plugin_id}/shares and returns `SyncPageCursor[BetaPluginShare]`. It takes the plugin's ID as its first argument. This is the only method that the Python SDK has for plugin shares, so the `shares` resource lets Esperanza's script read them but gives it no call to add or remove one. In the example, `client` is the SDK client and `params` holds the keyword parameters.

```python
shares = client.beta.organization.plugins.shares.list(plugin_id, **params)
```